The TTL, or cache lifetime, settles what happens when automatic caching and an explicit breakpoint land on the same final block of a Claude Messages API request. This arises when the request has a top-level `cache_control` field and its last block carries `cache_control` too. With equal TTLs, automatic caching becomes a no-op. With unequal TTLs, such as the default 5 minutes on one and `"ttl": "1h"` on the other, the API returns a 400 error.